**Q: Our app processes patient records, and we call Claude through Microsoft Foundry. Should we ask for zero data retention first and then add the HIPAA arrangement on top?**

You don't need both. For an organization that handles protected health information (PHI), HIPAA readiness is the arrangement to use with Claude in Microsoft Foundry. Legacy zero data retention (Legacy ZDR) isn't required in addition.

Put your effort into the HIPAA readiness requirements: a Business Associate Agreement (BAA) with Anthropic, the HIPAA configuration enabled on your Azure subscription, and a BAA with Microsoft if the deployment is hosted on Azure. Review the exclusions before sending PHI. Claude Code through Microsoft Foundry is one of them.